At a logistics company, the LLM gateway exposes Opus 4.8 under the in-house label `my-gateway-opus`. Hana administers developer tooling there, and colleagues keep reporting that Claude Code calls the model unrecognized and guesses how much conversation it can hold.

Since the label is only another name for a model Claude Code already knows, Hana can link the two. A `modelOverrides` entry does this, with the Anthropic model ID as the key and her gateway's ID as the value:

```text
"claude-opus-4-8": "my-gateway-opus"
```

She has a second route as well: list `my-gateway-opus` in a `modelPicker` row and set that row's `behavesAs` to the known model. Either approach gives Claude Code the real context window, which determines the size it auto-compacts the conversation to fit. Both also suit a provider's own name for a known model.